A solar installer's quoting assistant reviews several hundred roof surveys in one go, and the owner asks whether that bulk work is covered by the spending cap on the session or can run past it.

The cap covers it. In Claude Managed Agents (beta), the agent can start a dynamic workflow run, which spreads work with many pieces across threads, each with its own context. The model requests that a run makes count toward the session's usage and its budget, whose amount is in cents ("500" is $5).

When the session reaches the budget, every open run pauses and stays open. Each run that wasn't already idle gets a `workflow_run.status_idle` event, and a run that was already idle gets no new one. The quoting tool should therefore show the surveys as paused, not as finished or failed. Raising or removing the budget resumes the runs that the budget paused.